**Q: Do the user interfaces in my modified GPLv3 program need to show legal notices?**

Section 5(d) of GPLv3 says that if the modified work you convey has interactive user interfaces, each must display Appropriate Legal Notices. One exception applies: if the original program has interactive interfaces that do not display them, your work need not make them do so.

An interface displays Appropriate Legal Notices through a convenient, prominently visible feature that shows an appropriate copyright notice and tells the user that there is no warranty (except to the extent warranties are provided), that licensees may convey the work under the license, and how to view a copy of it. The anthropics/skills repository carries this license text in THIRD_PARTY_NOTICES.md for FFmpeg 7.0.2.